The Restream plugin for Claude handles three parts of live streaming, according to its listing in the Claude marketplace: scheduling streams, broadcasting them and managing them. The listing says this works across 30+ platforms and names four as examples, which are YouTube, X, LinkedIn and Twitch. All three activities are described as happening "directly from Claude."